**Q: Is `model` on `anthropic_beta_agent` just a string with the model name? I tried thinking through how to output it and wasn't sure.**

It is a nested attribute, not a plain string. In the Anthropic Terraform provider, the `anthropic_beta_agent` data source puts the model identifier and configuration of a Claude Managed Agents agent under `model`, which has four read-only fields. `id` is the String naming the model that powers the agent. The remaining three are `effort` (how hard Claude works on each inference call), `inference_geo` (the geographic region for inference) and `speed` (the inference speed mode). For the name alone, read `model.id`.

```hcl
output "model_id" {
  value = data.anthropic_beta_agent.example.model.id
}
```